**Document formatting in `reranker_fn`**

`reranker_fn`, the Python function that re-ranks search results with Claude in the Claude Academy course "Claude with Amazon Bedrock", starts by formatting its input. Each document is wrapped in a `<document>` tag that holds a `<document_id>` and a `<document_content>`. The formatted documents are joined with newlines, and the joined text goes into the prompt along with the user's `query_text`.

```python
def reranker_fn(docs, query_text, k):
    joined_docs = "\n".join([
        f"<document><document_id>{doc['id']}</document_id>"
        f"<document_content>{doc['content']}</document_content></document>"
        for doc in docs
    ])

    prompt = f"""You are about to be given a set of documents...
    {query_text}
    {joined_docs}
    """
```